A developer who has worked through Claude-specific prompting techniques may want broader reading on how to write prompts well. Anthropic directs readers who are after that general prompt engineering craft, beyond what is particular to Claude, to a blog post. The post is about best practices for prompt engineering, and it can be read at `https://claude.com/blog/best-practices-for-prompt-engineering`.